# Named AWS profile: what Claude Desktop sends to the SSH host

A named profile, in a Claude Desktop SSH remote session on Amazon Bedrock, keeps the device's AWS credentials on the device. From the profile, Claude Desktop passes the host two things: the profile's name and the folder that holds the AWS files. The Claude Code engine then signs in with the host's profile of that name, in the AWS Region from the Claude Desktop configuration. The `inferenceCustomHeaders` value and the telemetry collector's endpoint and headers still go to the host. This needs Claude Desktop 7.37095.0 or later and a Linux or macOS host.